**A note to a new teammate, before you click "allow"**

You are about to leave `/claude-api hillclimb` iterating on our Claude-powered app overnight, and the agent will show you the eval runner command and ask you to allow it for the session. Here is what that request means.

The reason it asks up front is practical. If a permission prompt appears in a round that nobody is watching, the round stalls. Allowing the exact command before the first unattended round prevents that.

The approval carries weight, though. That allowlist entry is the security boundary for the loop, and everything the command executes runs under your standing approval. Two habits follow. Allow the one runner command and nothing broader. And keep its dependencies pinned: have a lockfile and install with `npm ci`.

You will also hear about the harness-integrity gate in the eval scaffold, and you should know its limits. The runner computes a hash over three things: its own file, any lockfile sitting next to it or in the directory you run it from, and whatever `_state.json.harness_paths` lists. A change inside `node_modules/` goes unnoticed. So does a different interpreter or SDK version, or an edit to a file that is missing from `harness_paths`. If you want an edit to our grader file to be caught, that file has to be on the list.

Treat the gate as something that notices changes on top of the allowlist, not as a second boundary. Against an agent that can already write wherever you can, the gate offers no defense; the narrow allowlist scope does that job.